Owen, a lawyer at a software startup, took the short setup route, and a draft now reads more cautiously than his team would write it. He wonders where that tone came from.

An untuned default is the usual cause, according to the cold-start-interview skill of the `ip-legal` plugin in anthropics/claude-for-legal. On the quick start path, Claude asks only Part 0 (role, practice setting, integrations) and Part 1 (practice-area mix). Everything else in the config is written with `[DEFAULT]` markers, including enforcement posture, approval thresholds and brand watch.

Claude's closing message on that path anticipates Owen's situation: "When a skill's output feels off, that's usually a default you should tune — it'll tell you which." To go through the whole interview, he can run this at any time:

```
/ip-legal:cold-start-interview --redo
```